A logistics startup has an agent that rebooks delayed freight, and a developer wants it faster. Her draft test script tries every level of model exertion she has seen mentioned anywhere, as long as it sits below the default.

The setting is effort on the Claude API, which determines how many tokens a Claude model spends on thinking, text and tool calls. Her list of levels needs two corrections.

First, the sweep should cover only the levels the model accepts together with the `thinking` setting her code sends. She should check Anthropic's effort parameter documentation for her model and drop any level that doesn't qualify.

Second, the sweep should include levels above the default as well as below it. In an agent loop, effort usually changes the number of calls too, so only a measurement on her eval of real rebooking tasks shows which level serves best. Higher levels add cost, which she should count.